Finding out whether an organization's policy has disabled Claude in Chrome, and which policy key did it, became possible from within Claude Code in version 2.1.353. Two sandbox problems on macOS and Linux started producing warnings in the same release. One is a Windows-style sandbox path written in the user's own settings. The other is a managed `sandbox.enabled: false` that switches off the sandbox setting the user chose. All of this is reported by `claude doctor`.